Section 2.2, Background, of a protocol produced by the clinical-trial-protocol skill in Anthropic's healthcare plugin has five lettered subsections. They are A. Disease/Condition Overview, B. Current Standard of Care, C. Device Background (devices only) or Drug Background (drugs and biologics only), D. Rationale for Current Study Intervention, and E. Similar Clinical Trials and Lessons Learned. Citations and NCT numbers, the identifiers of registered trials, are drawn from the clinical research the skill carried out in its Step 1.